Overriding a workspace's rate limit from the shell takes a workspace ID, the `id` of the organization's rate-limit entry, an API key and a JSON body. Here the body gives `fast_itpmca` a value of 0, and the key travels in the `Authorization` header:

```bash
curl https://api.anthropic.com/v1/organizations/workspaces/$WORKSPACE_ID/rate_limits/$RATE_LIMIT_ID \
    -H 'Content-Type: application/json' \
    -H 'anthropic-version: 2026-10-21' \
    -H "Authorization: Bearer $ANTHROPIC_API_KEY" \
    -d '{"limits": [{"type": "fast_itpmca", "value": 0}]}'
```

The `anthropic-version` header may be left out. This curl command invokes the Claude API's beta Set Workspace Rate Limits endpoint.